**What a rejected-beta error from the Claude API settles, and what it leaves open**

Imagine an internal dashboard that shows failed Claude API calls with a one-line cause beside each. One row holds the `400` response to a request whose `anthropic-beta` header, the header that names beta features, was set to `invalid-beta-name`:

```json
{
  "type": "error",
  "error": {
    "type": "invalid_request_error",
    "message": "Unexpected value(s) `invalid-beta-name` for the `anthropic-beta` header. Please consult our documentation at platform.claude.com/docs or try again without the header."
  },
  "request_id": "req_011CcnGfC9fELffo2EALu4Wd"
}
```

**Settled by the response.** The trouble lies in the `anthropic-beta` header, and the value that the API refused is `invalid-beta-name`. The error type is `invalid_request_error`, and the failed call has the request ID `req_011CcnGfC9fELffo2EALu4Wd`.

**Left open by the response.** The same `400` error comes back when a name is spelled correctly but the calling organization has no access to that beta. A dashboard label such as "misspelled beta" would therefore be wrong for some rows. "Beta rejected: invalid name or no access" covers both causes, and a person can separate them by comparing the refused value with the name in the feature's documentation.

**Feeding the dashboard.** Services built on the client SDK can catch the SDK's typed exceptions and report failures from those handlers. To write labels for other failures, the dashboard's authors can turn to https://platform.claude.com/docs/en/api/errors, the errors page, which explains the HTTP status codes the Claude API returns, the shape of its error responses and its request IDs.